Skills API endpoints on Claude Platform cover uploading, versioning and managing custom Agent Skills. The scope of distribution is the workspace: once a Skill has been uploaded through the API, all members of that workspace have it available. This makes the Skills API the deployment route when an enterprise wants workspace-wide access to an approved Skill. One exception applies, which is that sharing works differently on Claude Models on Google Cloud (Anthropic managed).